More than 1,500 people applied for a place, and 310 founders and builders ended up participating, at a 12-hour hackathon in San Francisco on June 13, 2026. Many came from around the world. The challenge was to take an idea to a working demo within a single day, with $500 in credits given to each person. Anthropic hosted the event, which was called the Claude Opus 4.8 Build Day hackathon after the model that participants built with.